# Troubleshooting the financial services plugins in Claude

**"I can't find Browse Anthropic sources."**
The usual path to Anthropic's Financial Services marketplace is Customize > Plugins > Add > Add marketplace, then Browse Anthropic sources, then Add beside Financial Services, then Done. On Team and Enterprise plans that option is not displayed. There, Financial Services is added by an admin for the entire organization, under Organization settings > Plugins & skills, so the request goes to your admin.

**"The marketplace is added, but I have no plugins yet."**
Adding the marketplace makes its plugins available; each one still has to be added. Open the Plugins page, select a plugin, and select Add. Begin with financial analysis, the core plugin, then add the others your workflow needs. If a plugin comes with connectors, connect them when prompted.

**"I can't get access to a data connector."**
The financial analysis core plugin includes MCP connectors, which link Claude to third-party data providers such as Daloopa, Morningstar, S&P Global, FactSet, Moody's, MT Newswires, Aiera, LSEG, PitchBook, Chronograph, and Egnyte. Having the plugin does not necessarily grant access to the data. A connector may require its own subscription or API key from that provider, and the provider is the party to contact for details.

**"Claude customized a plugin for my firm, but it isn't in my account."**
When Claude makes the requested changes to a financial services plugin, it presents the result as a file card. Selecting Save plugin is the step that adds the customized plugin to your account.